**Q: Hi all, we just moved our self-hosted Claude Code runners over to Bedrock so model calls go through our AWS account. Everything works except Claude won't search the web anymore. Is there a toggle I forgot?**

There's no toggle. Web search isn't available on Amazon Bedrock, so sessions in a Claude Code self-hosted environment that send their model requests there don't have it. A self-hosted environment runs cloud sessions on your own infrastructure through a runner process you deploy, and is in public beta on Team and Enterprise plans. Missing web search is one of several differences from sessions that use the Anthropic API, and other CLI capabilities vary by provider too.